`model`, `maxTurns` and `cwd` are three common options for a Claude Agent SDK session. `model` picks the model that the session uses. `maxTurns` caps the turn count, and in Python it is spelled `max_turns`. `cwd` sets the working directory. All three go on the options object passed to `query()`, and each is optional. A TypeScript example:

```typescript
const options = {
  model: "claude-sonnet-5",
  maxTurns: 8,
  cwd: "/path/to/repo",
};
```